The "REST API 5-Minute Preflight Runbook" is a file in the partner-built Zoom plugin, kept at `partner-built/zoom-plugin/skills/rest-api/RUNBOOK.md` in Anthropic's knowledge-work-plugins GitHub repository. It is meant to be used before deep debugging, and its purpose is to catch common Zoom REST API integration failures fast. The runbook describes its own status in a short note: `SKILL.md` is the standard entrypoint for an agent skill, while the runbook itself is a recommended operational convention and not a required skill file.